The API key for an internal ticketing server was rotated overnight, and Yusuf, an Owner on a Claude Enterprise plan, is hunting for an edit field to enter the new one. The same server will also move to a new address next month.

A custom connector, which is a remote MCP (Model Context Protocol) server added to Claude by URL, keeps the authentication settings it was added with. OAuth credentials and request headers can't be changed afterward. To change them, or to change the connector's URL, Yusuf removes the connector and adds it again with the new details.

He removes it in **Organization settings > Connectors** through the three-dot menu on its row, which removes it for everyone in the organization, and then enters the new key in the **Add custom connector** dialog. Members who signed in then need to reconnect. The address change will take the same remove-and-add procedure.